Rosalind runs a two-person landscaping firm, and her whole working day passes through one business mailbox: quotes arrive by email, site visits sit on the calendar, and supplier numbers live in the address book. She wants an AI assistant that can see all of it without her pasting things into a chat window. Her mailbox is hosted by Titan, so the Titan Email plugin in the Claude marketplace fits the case. Its integration, called Titan MCP, connects Claude to a Titan business email account. Once the connection is in place, four parts of that account are accessible to Claude: email, calendar, tasks and contacts. Rosalind starts from the Titan Email listing in the Claude marketplace, which has an "Add to Claude" link that opens in a new tab.